**Q: I'm new to the TRES Finance plugin for Claude Code and a bit nervous about it editing our org configuration. What is it supposed to do between my request and the actual change?**

The plugin's tres-settings-management skill lays out six steps for Claude to follow when changing TRES organization settings:

1. Read the current values of the settings being changed.
2. Show you a before/after comparison table.
3. Warn you if any high-risk settings are involved.
4. Ask for your approval.
5. Execute the mutation.
6. Confirm by showing the values that the mutation returned.

Under these instructions the write comes fifth, after the comparison, any warning and your approval. The values you see at the end come from the mutation's response.